A support engineer has exported an IndexedDB storage file while testing the claude-for-msft-365-install plugin. Her database health check stops with an error, and she fears the copy is damaged.

The plugin's `verify` skill describes this case. On exported IndexedDB files, `PRAGMA integrity_check` and `SELECT count(*)` both fail with `no such collation sequence: IDBKEY`. A collation sequence is a rule for ordering values, and this one is WebKit's custom collation. The skill says the error is not corruption: the same failure occurs on the original file that the export was made from.

To confirm that the export is complete, she runs a different query on both sides, the original and the export, and compares the results:

```sql
SELECT sum(length(value)) FROM Records;
```